The prices in a founder's recorded pitch are out of date. Somewhere in the video he spends a while on the old plans, and he doesn't want to scrub along a timeline hunting for where that passage starts and ends.

Editing by transcript, a feature of the Tella connector for Claude, answers this. The transcript is the text of what was said in the video, and he can point to a passage by its content. According to Tella's listing in the Claude marketplace, a user can say "cut the part where I talk about pricing" and Claude finds that part and removes it. He can also quote words from the transcript to mark the section he wants cut. The connector's tool list includes one named `cut_clip_by_transcript`.